**Trusting a parent folder isn't enough to run an MCP header command**

Accepting trust for a parent folder does not let Claude Code (v2.1.238 or later) run the header command of an MCP server declared in a project below it. The automatic trust that `claude -p` and SDK sessions receive for settings-file hooks doesn't unlock it either. For project `.mcp.json` and local-scope servers, you have to accept the trust dialog for the specific project directory holding the declaration. The check exists because that command, the server's `headersHelper`, can be any shell command at all.